**GoCardless plugin (Claude marketplace)**

The GoCardless plugin is listed in the Claude marketplace on claude.com under the description "Build GoCardless payment API integrations." Its listing says that it gives intelligent, context-aware guidance for building GoCardless payment integrations, and that this guidance is available directly from Claude. The intended use is development work that connects an application to the GoCardless payment API.